Carmen runs a background loop that polls two things while she works in Claude Code: whether a configuration file was edited mid-session, and whether her project's schema file changed on disk. The loop is clumsy, and she has to remember to start it.

Two hook events do this watching for her. A hook is a user-defined handler that Claude Code executes automatically on a lifecycle event. `ConfigChange` fires when a configuration file changes during a session. `FileChanged` fires when a watched file changes on disk, and for this event the `matcher` field specifies which filenames to watch.

She registers a handler on `ConfigChange` to log configuration edits. For the schema, she registers a `FileChanged` hook, names the schema file in `matcher`, and points the handler at her regeneration script.